When an organization sends more fast-speed traffic to the Claude API than it is allowed, the response is a `429` carrying a `retry-after` header, which tells the client when capacity will be available. The allowance it ran past is not one of the standard rate limits. It is the separate fast mode rate limit, visible on the Claude Console's Rate limits page. For Claude Models on Google Cloud (Google managed), Google Cloud handles limits and quotas instead.